Chronograph's AI-first operating model, built on Claude Enterprise, has become a competitive advantage in client pitches, according to Anthropic's case study. The private equity analytics company handles more complex client needs and product development without traditional headcount scaling, which improves unit economics as it grows. Co-Founder and CEO Charlie Tafoya said, "Claude has changed what's possible for a company our size," and added that Claude's capabilities helped junior employees ramp up and deliver impact beyond their traditional role boundaries.